**Am I right that orange is Anthropic's lead accent color? And what colors do shapes get when Claude uses the brand skill?**

You are right. In the `brand-guidelines` skill from Anthropic's article "How to create Skills" (November 19, 2025), Orange `#d97757` is the primary accent. Blue `#6a9bcc` is the secondary accent, and Green `#788c5d` is the tertiary one. The skill, which gives Claude custom instructions for applying Anthropic's colors and typography, uses these three accent colors for non-text shapes. It cycles through orange, blue and green, with the stated aim of maintaining visual interest while staying on-brand.